The Activity Feed of a Claude Enterprise organization records changes to the scope of Inference hooks, the feature that has an AI security server allow or deny requests. Edits to the list of excluded roles show up as role permission changes, named `rbac_role_permission_added` and `rbac_role_permission_removed`. Changes to the **Inspect** setting, which picks between excluded roles and selected roles, are recorded in the feed too, as are changes to the inspected roles.